The `file` argument of `client.files.upload`, the Files API upload method in the Anthropic Python SDK (0.124.0 or later, no beta header), takes three kinds of value. One is a `(filename, content, content_type)` tuple. Another is a `pathlib.Path` or any other `PathLike`, which the SDK reads for you and which is async-safe with `AsyncAnthropic`. The third is an open binary file object.

```python
client.files.upload(
    file=("report.pdf", open("report.pdf", "rb"), "application/pdf"),
)
```